**`/loop` in Claude Code dies after a week, right?**

That was the old limit. Starting with Claude Code 2.1.330, `/loop` and recurring scheduled tasks run for up to 30 days instead of 7, and they say when they end. Two conditions apply. First, the longer run holds only while the session that owns the task keeps running. Second, the change is not retroactive: a task made before the 2.1.330 release still ends at 7 days. If one of your recurring tasks stopped after a week, check whether it was created before you upgraded, because only tasks made from that release onward get the 30-day span.